Whether a change to an Agent Skill really made things better can be checked with a blind A/B comparison. The two sides may be different versions of the same skill, or one run with the skill and one without it. The judges see the outputs but are not told which side produced each. In Anthropic's skill-creator, those judges are called comparator agents.